# Decision Guide: Thread Usage or Session Usage for Advisor Costs in Claude Managed Agents

A Managed Agents session (beta `managed-agents-2026-04-01`) with an advisor, a more capable model that the working model consults mid-turn, reports usage at two levels. The right one depends on the question.

**"What did one consultation cost?"** Read the advisor thread. Consultations are real session threads, and each keeps its own cost apart from the primary thread's figures. Take the id from the consultation's `session.thread_created` event, retrieve the thread, and look at its `usage`.

**"What did the whole session cost?"** Read the session. In Python, with `client = anthropic.Anthropic()` and a created `session`:

```python
BETAS = ["managed-agents-2026-04-01"]

total = client.beta.sessions.retrieve(session.id, betas=BETAS).usage
print(total.input_tokens, total.output_tokens, total.list_cost.amount)
```

The aggregate offers `input_tokens`, `output_tokens` and `list_cost`, all of which include the advisor consultations.

**"Is the primary thread's usage enough?"** No. Advisor tokens are billed on top of the primary thread's, so that thread alone leaves out the consultations.

**"Should advisor costs be added to the session total?"** No. The session aggregate has counted them once, and a second addition would overstate the spend.

**"How large a share went to the advisor?"** Read both levels and compare them. The Claude Cookbook advisor run published July 23, 2026 gives one data point. Its single consultation with `claude-opus-5` used 603 input tokens and 2,468 output tokens for $0.07. The session as a whole came to 15,553 input tokens and 8,491 output tokens for $0.21, with that $0.07 inside the total. The advisor made up about a third of the list cost in that one run.